**Q: I want to combine three PDFs in Python the way the `pdf` skill in Anthropic's research-agent demo does it. I believe you make a single writer object and feed it every page from every file. Is that right?**

Yes. The `pdf` skill in the claude-agent-sdk-demos repository merges with pypdf by creating one `PdfWriter()`, opening each input with `PdfReader`, and calling `writer.add_page(page)` for every page:

```python
from pypdf import PdfWriter, PdfReader

writer = PdfWriter()
for pdf_file in ["doc1.pdf", "doc2.pdf", "doc3.pdf"]:
    reader = PdfReader(pdf_file)
    for page in reader.pages:
        writer.add_page(page)

with open("merged.pdf", "wb") as output:
    writer.write(output)
```

After the loops finish, `writer.write(output)` saves the combined document to `merged.pdf`, which is opened in `"wb"` mode. The writer is created once, before the loop, while a new reader is created for each input file.